A chief of staff at a medical supplies distributor is running a workshop to find harder problems for AI agents than basic automation. Participants keep asking for examples of what such a project looks like.

The 2026 State of AI Agents Report names three high-leverage complex use cases. One is customer intelligence that informs sales strategy. Another is contract lifecycle management that connects legal through procurement. The third is strategic planning agents that synthesize inputs from finance, operations and product teams. The report describes this kind of work as requiring coordination across systems, functions and decision points, which gives the workshop a test for its own ideas. It argues that companies identifying their highest-leverage complex use cases now can build capabilities and institutional knowledge while others are still focused on basic automation.